`meeting.participant_joined` is the Zoom WebSocket event triggered when a participant joins a meeting. The sample in the partner-built Zoom plugin's WebSockets event reference nests a `participant` object inside `payload.object`. That nested object has five fields: `id`, `user_id`, `user_name`, `email` and `join_time`.

```json
{
  "event": "meeting.participant_joined",
  "payload": {
    "account_id": "abcD3ojkdbjfg",
    "object": {
      "id": 1234567890,
      "uuid": "abcdefgh-1234-5678-abcd-1234567890ab",
      "host_id": "xyz789",
      "participant": {
        "id": "participant123",
        "user_id": "user456",
        "user_name": "John Doe",
        "email": "john@example.com",
        "join_time": "2024-01-25T10:02:00Z"
      }
    }
  }
}
```